**Q: Our Claude Platform on AWS private offer probably won't be accepted until the 20th. If the team starts on the 1st, will the monthly invoice be discounted as a whole?**

No. The cutoff is the moment the private offer is accepted. Usage on Claude Platform on AWS that happens before acceptance cannot have the discount applied to it later, so traffic from the 1st up to acceptance wouldn't get the negotiated pricing.

One more check if your company also buys Claude through Amazon Bedrock: when a Bedrock private offer already exists, speak to your Anthropic account representative or your AWS account representative before you get started with Claude Platform on AWS. That conversation is how you make sure your discounts are applied correctly.